**Q: I've kept books in Xero for years. My understanding is that a purchase divided across categories is still one document there, so a duplicate check should look at whole documents. Does Anthropic's month-end skill see it that way?**

It does. According to the gotchas reference of the month-end-prep skill, part of Anthropic's small-business plugin, a split transaction in Xero is one document whose `line_item_cardinality` is above 1. The instruction for duplicate checks in Xero is therefore "compare documents, never lines." This is the Xero counterpart of the skill's QuickBooks rule, where split rows are recognized by a shared transaction id, `TxnID`. In both ledgers the skill holds that splits of the same transaction are never duplicates.